**What should I send support about a Claude API thinking error?**

*I've tried the usual fixes for an error about thinking blocks and I'm stuck, so I'm about to contact support. Is a short paraphrase of the error enough?*

Send two exact items instead. The first is the `request-id` header from the response that failed. The second is the error message in full, not shortened or reworded.

Many errors about thinking blocks, the blocks that hold Claude's reasoning, begin with a location in your request, as in this one:

```text
messages.{i}.content.{j}.thinking.signature: Field required
```

Copy that leading path together with the rest of the text, and include it with the `request-id` value in your message to support.